Moving a channel or workspace onto a restricted runner pool, or off one, is a change for an organization owner to make in claude.ai. The Claude Tag API, in beta for Claude Enterprise organizations only, refuses a request whose `settings.environment_id` would cause either move. The refusal has status `400`, and its error code is `runner_pool_restricted`.